Step 5 of the cash-flow-snapshot skill in Anthropic's Small Business plugin flags risks, and its worked example shows two kinds. A payroll crunch arises when payroll falls before the lag-adjusted receivables arrive; it is assessed on low-band inflows and comes with a recommendation to confirm receivables timing with the customers before payroll. Late-payer risk arises when a customer's habitual payment lag pushes its invoice past the payroll date.